Five people answer member requests at a chain of coworking spaces. They used to lose part of each day forwarding messages to one another, and they say work feels smoother now that Claude assigns tickets. Their manager would like evidence firmer than a feeling.

Agent productivity is the criterion that fits. It looks at how many tickets agents can handle effectively after the routing solution is implemented, and improved routing should raise it. The unit is tickets resolved per agent per day or per hour.

The developer pulls that figure for the weeks before the Claude-based router launched and again for the weeks after. The goal is an improvement of 10–20 percent after the new routing system is implemented. An agent who previously resolved 30 tickets a day would meet it by resolving 33 to 36.